**Q: My desktop-control agent is flaky and costs more than I'd like. Is there reference code from Anthropic showing how to do this well?**

The Computer Use Best Practices quickstart, in the GitHub repository anthropics/claude-quickstarts, demonstrates common patterns for more reliable and cost-effective computer-use agents. It covers seven: explicit tool definitions, correct image sizing and pruning, prompt caching, server-side compaction, batched tool calls, a sandboxed shell, and trajectory recording. The project pairs with Anthropic's computer-use best-practices guide at claude.com/blog/best-practices-for-computer-and-browser-use-with-claude. It is a native-macOS implementation that runs directly against the macOS desktop, and the repository's README warns you to run it in a virtual machine.